**`403`: self-hosted runners are disabled by your organization's policy**

A script that tries to create a Claude Code self-hosted environment through the API may get back a `403` `permission_error` with this message:

```
self-hosted runners are disabled by your organization's policy
```

The organization hasn't yet enabled the feature, which is a public beta for Team and Enterprise plans. The create call keeps failing this way until someone with the Owner role switches on **Allow self-hosted environments** for the organization.